**`updated_at.gte` on the remote session list: what else do I send?**

*I saw this parameter in a coworker's Compliance API poller. Does it work alone? And what's the difference from `.gt`?*

Pair it with `order_by=updated_at`. As of December 3, 2026, the Compliance API's remote session list could return only the sessions with activity since a time you give, and the way to ask was that ordering plus one lower bound:

```
order_by=updated_at&updated_at.gte=<time>
order_by=updated_at&updated_at.gt=<time>
```

Either bound was accepted. As the suffixes suggest, `gte` means at or after the time and `gt` means after it. A poller supplies the time from which it wants activity and receives just those sessions instead of the full list.